"Confirm Integration Surface" is the first step of the Probe SDK 5-Minute Preflight Runbook in the partner-built Zoom plugin of Anthropic's knowledge-work-plugins repository. It asks for three confirmations. The use case should be web diagnostics, not the meeting/session join runtime. The scope should be settled as device checks only, network checks only, or full diagnostics. The renderer target strategy should be decided between `video-tag` and a canvas-based renderer.